**I'm writing a dispatcher for computer actions from the Claude API. What fields can I count on in each tool call block?**

In the beta Messages reference, computer toolset blocks such as `BetaComputerScrollToolUseBlock`, `BetaComputerWaitToolUseBlock`, `BetaComputerScreenshotToolUseBlock` and `BetaComputerZoomToolUseBlock` share one shape. Each has `type: "tool_use"`, an `id` string, an `input` specific to that tool, a `name` equal to the member tool's name (`"scroll"`, `"wait"`, `"screenshot"`, `"zoom"`), and `toolset_name: "computer"`. A `caller` field is optional; it says which party invoked the call, the model directly or a server tool on its behalf. For example:

```json
{
  "type": "tool_use",
  "id": "example_id",
  "name": "wait",
  "toolset_name": "computer",
  "input": { "duration": 5 }
}
```

The `name` tells you which `input` shape to expect.